The diff mod, Claude Code's `/diff` pane plugin, has a protection in its bundled build that switches off a repository's filter drivers in certain sessions, such as sandboxed ones. Where it applies, a git command that may read the working tree does not run at all if the repository's config cannot be read in full, has an `includeIf` other than `gitdir:` or `gitdir/i:`, names a git-lfs extension, or names a driver that cannot be switched off. A file under a switched-off driver shows `No diff content`, because its hunks would show the file's plain text against the form git stores.